**Moving from Amazon Bedrock to Claude Platform on AWS**

An escape-room company generates player hints with Claude on Amazon Bedrock and is switching to Claude Platform on AWS. "It's all Amazon, so the Python code shouldn't change," says the migration ticket.

The code does change, because the Anthropic Python SDK treats these as separate platforms. Bedrock is served by `AnthropicBedrockMantle` or `AnthropicBedrock`, whose dependencies come from `pip install "anthropic[bedrock]"`. Claude Platform on AWS is served by `AnthropicAWS`, which has a different pip extra.

The ticket should list three steps. First, install the `aws` extra:

```bash
pip install "anthropic[aws]"
```

Second, replace the Bedrock import:

```python
from anthropic import AnthropicAWS
```

Third, give the client a workspace ID, either as the `workspace_id` constructor argument or through the `ANTHROPIC_AWS_WORKSPACE_ID` environment variable. The team should also record on the ticket that `AnthropicAWS` is in beta.